**Recipe: ask many questions about one photo with the Files API**

Suppose an application asks `claude-opus-5-6` several things about the same photograph over the course of a day. The Files API suits this job: it stores the image after a single upload and returns a `file_id`, an identifier that later messages cite in place of base64-encoded image data. It is also the option to pick when the aim is to avoid encoding overhead. Amazon Bedrock and Claude Models on Google Cloud (Google managed) take only base64 images, so this recipe does not apply there.

**Step 1: upload.** With the Anthropic Python SDK, open the file in `"rb"` mode and pass `client.files.upload` a tuple of file name, file object and media type.

```python
client = anthropic.Anthropic()

with open("vision-example.jpg", "rb") as f:
    file_upload = client.files.upload(file=("vision-example.jpg", f, "image/jpeg"))
```

**Step 2: reference the ID.** The `image` content block uses a source of type `"file"`, and `file_upload.id` supplies the `file_id`.

```python
message = client.messages.create(
    model="claude-opus-5-6",
    max_tokens=1024,
    messages=[{"role": "user", "content": [
        {"type": "image", "source": {"type": "file", "file_id": file_upload.id}},
        {"type": "text", "text": "What colors dominate this photo?"},
    ]}],
)
print(message.content)
```

**Step 3: keep the order.** The image block sits ahead of the question on purpose. Claude's vision models, including `claude-opus-5-6`, do best with an image-then-text layout, much as text prompts improve when long documents precede the query. Other orderings, with the image after the text or mixed into it, still work well.

**Why it helps in a conversation.** Every request in a multi-turn chat or agentic workflow carries the entire history again. A base64 photo would travel in full on each turn, which can raise request size and latency considerably as the exchange lengthens. References by `file_id` keep the payload small no matter how many images pile up.